To learn who removes files from the bucket that holds its Claude data, a ski-resort booking service diffs object listings every night. For a bucket set up for Enterprise Frontier Safeguards (EFS), CloudTrail data events do this better. Turned on for the S3 bucket, they record each delete a role makes, naming the role and its source identity, the label for the session's job. Lifecycle expiry is not in those events, so expired files leave no such record.

Any of the service's own IAM roles that need the bucket, including the one running Terraform, must keep `anthropic-efs-` out of their name and path. The bucket policy refuses every role whose name starts with that prefix, except roles in the same account with no path whose names continue with the bucket's 20-character digest and a hyphen.